Forty repositories make up a regional airline's crew-scheduling system, and a developer must report how each one reaches Claude on Google Cloud. Opening them one at a time would take a day.

A text search works, because client names in every Anthropic SDK follow one rule. `GoogleCloud` in the name means Claude Models on Google Cloud (Anthropic managed), and `Vertex` means Claude Models on Google Cloud (Google managed). The Java SDK shows the pattern with `GoogleCloudBackend` and `VertexBackend`.

Go is the catch, since it writes the words all lowercase: `googlecloud.NewClient()` for Anthropic managed and `vertex.WithGoogleAuth()` for Google managed. A case-sensitive search would skip those, so the developer ignores case:

```
grep -rniE "googlecloud|vertex" .
```

The search may also match unrelated code, so each hit needs a glance to confirm that it is an Anthropic SDK client.